**I got everything working in Claude Desktop's configuration window on my Linux laptop. Can I turn that into the managed file for our other Linux machines without retyping it?**

Yes. In the in-app configuration window for Claude Desktop on third-party (3P), click **Export**, choose **JSON config**, and save the resulting file as `/etc/claude-desktop/managed-settings.json`. Don't edit it.

There are two caveats. Earlier versions of Claude Desktop reject the exported file, so update each device before deploying it. Also, the no-editing rule has one exception: when you set up `sshHostProgramsPreinstalled`, its keys go at their nested places in the export, following that setting's own instructions.

The saved file must also be owned by root, readable by the users it configures, and not group- or world-writable.